A hung network disk left one of Lucia's Claude Code session processes stuck in uninterruptible I/O, and the self-hosted runner that started it waited well over 30 seconds before exiting. She had expected the 30-second default to apply.

`SELF_HOSTED_RUNNER_SIGKILL_GRACE_MS` sets how long the runner waits for the OS to deliver `SIGKILL` to such a child before the runner itself exits. Its default is `30000` milliseconds, but the value has a floor: `--post-session-hook-timeout-sec` plus 15 seconds, and 30 more when `--push-outcome-on-release` is set. At defaults, the effective minimum is 75 seconds.

Lowering the variable below the floor gains Lucia nothing. To wait longer, she sets a higher value in the runner's environment, the only place it's read from:

```bash
export SELF_HOSTED_RUNNER_SIGKILL_GRACE_MS=120000
```

This applies to self-hosted environments, in public beta on Team and Enterprise plans.